**Where the content policy enforcement pattern is overkill**

Anthropic's content policy enforcement cookbook, in the claude-cookbooks repository, builds a pipeline in which Claude compiles a written policy into rules and extracts typed fields from content, and a plain-Python rule engine decides the verdict. Its README says this pattern is "overkill for one-off classification with no policy-change story". When the task is a one-off and policy change isn't a concern, the README's position is that a single classification prompt does the job.